A research director comparing prediction vendors has two questions: how many kinds of drug-property assays the models cover, and whether they can be adapted to the molecules her company actually works on. Inductive Bio answers both in its Claude marketplace listing. The company says its full suite of models spans all tiers of ADMET assays (absorption, distribution, metabolism, excretion, and toxicity), including microsomal stability, efflux, CYP inhibition, brain penetration, hERG inhibition, and more. It also says the models are fine-tuned to each customer's chemical space to advance predictive performance. These are Inductive Bio's own claims about the full suite. The plugin's MCP server provides the LogD (lipophilicity) and pKa (acid/base ionization) models, and access to the full suite is arranged by reaching out at https://www.inductive.bio/book-a-demo.